**`/install-github-app` confirmation in Claude Code 2.1.327**

`/install-github-app` is a Claude Code slash command that can make changes to a repository. Claude Code 2.1.327, released on November 17, 2026, added a confirmation step to it. From that version, the command asked the user to confirm before it changed the repository, which gave the user a point to approve the change first.